**I'm new to operating Claude Code self-hosted runners. The auto mode check came back `off reason=betas_off`. What am I supposed to change?**

The variable involved is `CLAUDE_CODE_DISABLE_EXPERIMENTAL_BETAS`. The `off` on the `auto mode server check` line means at least one model request went without auto mode's server-side classifier review, and for `betas_off` the remedy is to remove that variable from wherever it's set. Wait until your proxy or gateway accepts beta features before you do so. Make the change on the test runner first, restart that runner, and run the test again in a new session.

If you search and the variable isn't set anywhere, report an issue instead. Self-hosted environments are in public beta on Team and Enterprise plans, and this check needs Claude Code v2.1.341 or later on the runner and in the session.